**Scope of `prefix_mismatch_behavior`**

The setting `thinking.block_binding.prefix_mismatch_behavior`, added to the Claude API by the beta header `thinking-binding-controls-2026-08-01`, acts only on the one request that carries it. It decides how that request treats thinking blocks that fail the prefix check, the test on models with preserved thinking (Claude Opus 5.6, for example) that `system`, `tools`, and earlier messages haven't changed. It doesn't repair those blocks. While the change is in place, they stay invalid on every later request that sends them, so each such request needs its own copy of the setting to get the chosen behavior.